**The `redacted_thinking` block (Claude Messages API)**

`redacted_thinking` is a content block type in the Claude Messages API whose only field besides `type` is a `data` string. That string is opaque and encrypted. When you include the block in a later request, `data` must be exactly what the API returned in the previous response, with no changes.

```json
{
  "type": "redacted_thinking",
  "data": "<data exactly as returned>"
}
```